A web connector links Claude to a cloud service, and setting one up takes five steps.

1. Find the connector in the connector directory, or click + > Connectors in any chat.
2. Select it and click Connect. On Team and Enterprise plans, an organization Owner must add that connector for the organization first.
3. Sign in with existing credentials on the service's login page, where the user is redirected.
4. Review the specific permissions Claude requests, then authorize access.
5. Return to Claude and test with a simple request such as "Can you access my [tool name]?"